With the busy season over, a tax preparer plans to downgrade his Claude Max plan. He still has two unused top-ups from the Fable 5.2 launch and is weighing three options: keep them for later, pass one to his business partner, or ask for their value as a refund.

None of these is possible. The top-ups are Fable limit resets, issued to eligible accounts for the Claude Fable 5.2 launch on November 9, 2026, and each one restores usage spent on Fable models. If he cancels or downgrades before using a reset, it's no longer available. Resets have no cash value and can't be transferred to another person. They may also be removed for fraud, abuse, or violation of Anthropic's terms.

To benefit from them, he should select "Reset for free" under Limit resets while still on Max, after spending Fable usage that a reset can restore.